The prefix check is a validation that the Claude API runs on Claude Opus 5.6 requests whenever a `thinking` block is sent back in the conversation history. It confirms that the `system` prompt, the `tools`, and the messages that come before that block haven't changed. Because of it, Messages API conversations on Claude Opus 5.6 need to be append-only. By default, a request that fails the prefix check returns a 400 error that describes the block as "bound to a different conversation".